`TOOLS.md` is the file in a Binder Gauntlet working folder that tells Claude how to call each tool on the user's machine. Binder Gauntlet is Anthropic's Claude Code skill for designing and checking de novo miniprotein binders, and it relies on open-source design and structure-prediction tools installed beforehand. The user starts from a copy of `TOOLS.md.example` and fills it in. According to the guide, "This is the only file you write."